The "Keep your personal account separate" checkbox in the Claude Team upgrade flow signals what the upgrade will do. If it is shown, the default is an in-place upgrade, meaning the existing organization itself becomes the Team organization. The organization ID does not change, and some of the account's content carries over to the Team plan. The move is one-way: content that has gone into an organization can't be returned to a personal account.